After a test run against Claude Managed Agents (beta), a developer may want to remove what the run created. The sessions can be deleted outright with `DELETE /v1/sessions/{session_id}`, known as DeleteSession, or archived with `POST /v1/sessions/{session_id}/archive`, known as ArchiveSession. The test agent is a different case. It cannot be deleted at all; the one way to retire it is archiving through `POST /v1/agents/{agent_id}/archive` (ArchiveAgent), and that step is permanent.